**Console logs in Claude in Chrome**

Console logs is the capability of the Claude in Chrome browser extension that lets Claude read what the browser console outputs. The readable information includes errors, network requests, and DOM state. It is aimed at developers, who can use it to identify problems in a web page and debug them while staying in the browser. Claude in Chrome is available on paid plans: Pro, Max, Ultra, Team, and Enterprise.